The condition keys `sts:IdentityTokenAudience` and `aws:CalledViaLast` narrow a grant of `sts:GetWebIdentityToken` in a custom IAM policy for Claude Platform on AWS. The first requires one of Anthropic's two audiences, and the second requires that the platform's gateway made the call. The `AnthropicFullAccess`, `AnthropicLimitedAccess` and `AnthropicReadOnlyAccess` managed policies apply this restriction as well.

```json
{
  "Effect": "Allow",
  "Action": "sts:GetWebIdentityToken",
  "Resource": "*",
  "Condition": {
    "ForAnyValue:StringEquals": {
      "sts:IdentityTokenAudience": [
        "https://api.anthropic.com",
        "https://platform.claude.com"
      ]
    },
    "StringEquals": {
      "aws:CalledViaLast": "aws-external-anthropic.amazonaws.com"
    }
  }
}
```